**Our bucket broke overnight. Does Anthropic hold the Enterprise Frontier Safeguards data until we fix it?**

*Claude Platform on AWS, customer-owned storage. I assumed it queues indefinitely and we could deal with it next week.*

Next week is too late. While the customer-owned bucket of an Enterprise Frontier Safeguards (EFS, in beta) workspace is failing, Anthropic is unable to write data to it. Roughly 1 day after a piece of data was sent, Anthropic deletes it if it hasn't been recovered by then. That clock runs from when the data was sent, not from when you spot the failure.

Tell your Anthropic account team the moment you notice that the bucket has stopped working.